**No exception was raised, and the turn still wasn't complete**

A `for event in stream:` loop over a Claude Managed Agents session can finish quietly in Python while the agent is mid-task. Early closure without an error is one way that the SSE stream ends, and outright failure is another. In both cases the client opens the stream again with `client.beta.sessions.events.stream(session_id=session.id)` and goes on reading. Reconnection stops only when a closing status has actually been seen, meaning `session.status_idle` whose `stop_reason.type` isn't `requires_action`, or else `session.status_terminated`.